**One managed file for Claude Code, the Code tab and Cowork**

Local sessions in Claude Desktop's Code tab and, by default, Cowork fall under the same managed settings file that controls Claude Code. An administrator deploying that file therefore affects these surfaces as well. In the HIPAA settings example of the anthropics/claude-code repository, the file in question is `settings-hipaa.json`, which gets installed under the name `managed-settings.json`.